**`output_config.effort` as the depth control for always-on thinking**

`output_config.effort` is the Claude API setting for thinking depth on Claude Opus 5.6, Claude Sonnet 5.6 and Claude Opus 5.5. It is used there instead of a thinking budget or disabled thinking, both of which return a 400. Left unset on those three models, effort is `medium`; Claude Opus 5 defaults to `high`. This TypeScript SDK request raises Claude Opus 5.6 above its default:

```typescript
const response = await client.messages.create({
  model: "claude-opus-5-6",
  max_tokens: 16000,
  output_config: { effort: "high" },
  messages: [{ role: "user", content: "What is 27 * 453?" }],
});
```